# How to make a first Claude API call from Python

The Anthropic SDK for Python is the library that lets a Python application reach the Claude API. These steps take a project from nothing to a printed reply.

**1. Check the interpreter.** The SDK requires Python 3.10 or later, so confirm the version of the environment that will run the program before installing anything.

**2. Install the package.** On PyPI the SDK is published under the name `anthropic`:

```sh
pip install anthropic
```

**3. Create a client.** A client is the object through which requests are sent. Import the `Anthropic` class from the `anthropic` package and instantiate it. The example below hands it an API key read from the `ANTHROPIC_API_KEY` environment variable.

**4. Send a message.** Call `client.messages.create()` with three arguments: `max_tokens`, `messages` and `model`. Here the model is `claude-opus-5-6` and `max_tokens` is 1024.

**5. Read the reply.** The call returns a message object, and the reply is found in its `content` attribute.

```python
import os
from anthropic import Anthropic

client = Anthropic(
    api_key=os.environ.get("ANTHROPIC_API_KEY"),
)

message = client.messages.create(
    max_tokens=1024,
    messages=[
        {
            "role": "user",
            "content": "Hello, Claude",
        }
    ],
    model="claude-opus-5-6",
)
print(message.content)
```

Note the two spellings in the import line. The lowercase `anthropic` is the package that pip installed, and the capitalized `Anthropic` is the client class inside it.